**I'm writing the endpoint for Inference hooks. What does Anthropic send me, and how do I know it's really Anthropic calling?**

Your AI security server, the HTTPS service a Claude Enterprise organization registers for Inference hooks, receives an HTTPS `POST` at the endpoint the organization configured. When a user submits a prompt on a governed surface, the body of that request contains the conversation transcript.

Authenticity comes from signatures. Each request is signed following the Standard Webhooks specification (https://www.standardwebhooks.com/), which lets your server confirm that Anthropic sent it. One condition matters here: signing applies once your organization has generated its signing secret, so have that secret generated before you rely on signature verification.